**Walkthrough: a parameterized query inside a Redshift Data API session**

This example uses the Amazon Redshift Data API shapes documented in the `redshift-api` skill of Anthropic's claude-tag-plugins repository. The goal is to filter rows by date and read them back.

An earlier `ExecuteStatement` call included `SessionKeepAliveSeconds`, opened a reusable session and returned a `SessionId`. Any temp table or `SET search_path` from that call is still in effect, and the cluster, database and user fields can be omitted from this request:

```json
{
  "SessionId": "...",
  "Sql": "SELECT * FROM events WHERE created >= :start",
  "Parameters": [{"name": "start", "value": "2024-01-01"}]
}
```

The placeholder `:start` refers to the parameter named `start`. Parameter names must match `[0-9a-zA-Z_]+` and are case-sensitive. Every value travels as a string, and Redshift casts it to the column's type. A NULL cannot go through `Parameters`; it has to appear as a literal `NULL` in the SQL text.

Once the statement finishes, `GetStatementResult` returns `Records`. Suppose the table has an `int8` column, a `timestamp` column and an empty third column:

```json
[{"longValue": 42}, {"stringValue": "2024-01-01 09:30:00"}, {"isNull": true}]
```

Each cell has one key that names its JSON type. Integers use `longValue`, `float4` and `float8` use `doubleValue`, `bool` uses `booleanValue`, and `varbyte` arrives as base64 in `blobValue`. Text, dates, timestamps and `numeric` values use `stringValue`. The timestamp follows `YYYY-MM-DD HH:MM:SS[.ffffff]`, with a space where a `T` might be expected and no zone; a `timestamptz` would add an offset. A `super` column would hold a JSON string in `stringValue`.